Sometimes the compute container for a Claude Tag session is too slow to come up, and the request ends before Claude does any work. The problem is a passing one, so the response is to go back to the Slack thread where it happened and mention Claude again. Claude starting on the task shows that the second attempt succeeded. The message that reports this timeout reads "Session failed to start: the session container never connected — please try again."